**Decision guide: which limit should a Claude agent loop carry?**

A limit on a Claude API task can count tokens, calls or seconds, and it can take one of two forms. A *stop* is applied from outside the model, by application code or by the API, and is invisible to the model. A *signal* is a count shown to the model so that it can pace itself, and nothing enforces it. Choose what to count by the problem at hand.

**A user is waiting: limit seconds.** The stop is a task timeout that your code enforces. The matching signal is the elapsed time, shown to the model as the task proceeds.

**The loop might not finish: limit calls.** Your code caps the number of calls per task, which is the stop. The signal is a last-call message, which tells the model that its next call is its final one.

**Replies run long: limit tokens.** Here the API enforces the stop, `max_tokens`, and it covers a single response. The signal is a task budget, an allowance that spans the whole loop.

As an illustration, take a support agent answering a live customer and a background agent that sometimes repeats the same search. The first has a person watching the screen, so a timeout and a visible clock suit it. The second has a looping risk, so a call cap with a last-call message addresses its actual failure. Putting `max_tokens` on the second agent would bound each response and leave the number of responses open.